**Questions and answers on scheduled deployments in Claude Managed Agents**

*Which product do scheduled deployments belong to?*
They are a feature of Claude Managed Agents. Each one is configured through a set of deployment fields.

*Can a deployment be kept under version control?*
Yes. `ant apply`, a command of the `ant` CLI from version 1.30.0 onward, creates and updates Claude API resources from files, and deployments are one of the six kinds it accepts. The other five are agents, environments, skills, memory stores and vaults. A deployment written as a file changes through the same review as the code beside it.

*How can a reviewer see what an edit will do before it takes effect?*
A dry run prints the detailed plan, including a field-by-field diff for each update, and changes nothing:

```bash
ant apply --dry-run .
```

The command is informational and exits 0 even when the plan is blocked, so its exit code is not a pass or fail signal.

*Is there a record of what a deployment has already done?*
A scheduled deployment keeps a run history. The plan from `ant apply` describes changes to the resource, whereas the history covers the runs themselves.

*Does stopping the schedule for a while mean deleting the deployment?*
No. A Managed Agents scheduled deployment can be paused. Removal is a separate action: `ant apply --prune` removes resources that are recorded in the lockfile, `claude-lock.json`, but are no longer declared in any file.

*What should a team watch for in CI?*
The updated `claude-lock.json` has to reach the default branch. If it never does, the next run creates the new resources a second time, scheduled deployments included. If the earlier run also updated a resource, the next run refuses to apply instead.